`event_start` and `event_delta`, the live-preview events of Claude Managed Agents, carry no `id` or `processed_at` of their own. The only identifier on them is the `id` of the event being previewed. It shows up as `event_start.event.id`, as `event_id` on every `event_delta`, and as `id` on the buffered event that arrives later. These always hold the same value.